Three customers of a wind-farm maintenance vendor each want the same turbine-log analyzer, and each buys cloud services from a different provider. The vendor's developer needs to know whether Claude can run analysis scripts in a sandbox under all three arrangements or whether she must build her own runner.

Claude's code execution tool, which runs Bash commands and file operations in a sandboxed container, has stable status on four platforms:

- Claude API
- Claude Platform on AWS
- Claude Models on Google Cloud (Anthropic managed)
- Microsoft Foundry (hosted on Anthropic)

One model has a narrower list. With Claude Mythos Preview, code execution is supported on the Claude API and Microsoft Foundry. If the analyzer used that model, she would plan those deployments around these two platforms and pick another supported model for the AWS and Google Cloud customers.